What is Vibe.co, and why does it show up in the Claude marketplace?

Vibe.co is a self-serve streaming TV advertising platform. Its listing in the Claude marketplace, at claude.com/marketplace/plugins/vibe-co, describes it as having 500+ premium channels. The tagline there reads "Plan, launch and measure TV ads wherever you use Claude." Vibe.co appears in the marketplace because it can be connected to Claude through the listing's "Add to Claude" link. Once connected, an advertiser can work on streaming TV campaigns by talking to Claude.